**Q: I'm pretty new to Zoom integrations. I assumed WebSockets would be less work to set up than webhooks, since I wouldn't have to host anything. Am I right?**

The Zoom plugin for Claude says the reverse. In the comparison table of its `setup-zoom-websockets` skill, WebSocket setup is rated as more complex, because it needs an access token and a connection. Webhook setup is rated as simpler, because it needs just an endpoint URL.

Part of your intuition does hold: the skill notes that WebSockets use a direct connection with no exposed endpoint. That appears as a security point, though, and the setup row still favors webhooks. The skill also lists a preference for simpler setup as a reason to choose webhooks.